Pensive is a small education company based in North America that builds AI teaching assistants for higher education on the Claude Platform. Anthropic's customer case study describes two of its products. The AI Grader reduces grading time by half, according to that case study, and the AI Tutor gives students at top universities a personalized learning experience that is available 24/7.